Does your Claude API application pull structured data off webpages, look for relevant passages in PDFs, or need one chapter out of a long document? Is the token cost of large documents a concern? All four cases benefit when Claude filters what it has fetched with code before loading it into context. The feature that does so is dynamic filtering in the web fetch tool, which works with Claude 4.6 and later models and Claude Mythos Preview once `type` is `web_fetch_20260209` or newer. Microsoft Foundry deployments hosted on Azure are the exception, since they support only the basic version.